A recipe-sharing community has three places where a Claude account comes into play: the registration page, the returning-member page, and profile settings. The copywriter suggested "Hop in via Claude" for all three. The sign-in button in Claude Platform OAuth (beta) comes with a list of six phrases, and that suggestion is not on it. Any of these may be used:

- Sign in with Claude
- Sign up with Claude
- Continue with Claude
- Log in with Claude
- Link your Claude account
- Link your Claude identity

The list has enough range for the site's three screens. The developer might choose "Sign up with Claude" for registration, "Log in with Claude" for returning members, and "Link your Claude account" in settings. "Continue with Claude" on every screen is also an option. The chosen phrase goes after the logo inside the `claude-button` anchor.